**Q: I'm making my first hire and have no HR person. What does the Claude Small Business plugin actually do for hiring, and must I connect something first?**

Two skills split the work. Before applications arrive, `job-post-builder` writes a job post, a structured interview guide with a scoring rubric, and an offer letter template. It needs no connector, although Docusign, Gmail and Google Drive are optional.

Once people apply, `hiring-screener` ranks them against the job's requirements, drafts replies, and schedules interviews. Its default tools are Docusign, Gmail, Google Calendar, Google Drive, Gusto, Microsoft 365 and Trello. Both skills come with the plugin, which requires a Pro, Max, Ultra, Team, or Enterprise plan.